`claude --cloud` starts a Claude Code cloud session whose VM clones the GitHub remote of your current directory at your current branch. Because the clone comes from GitHub, push any local commits before running the command. The exception is when Claude Code uploads your local repository as a bundle instead of cloning. The flag works with a single repository at a time, and the task runs in the cloud while you continue working locally.